`meta-account-audit` is the skill in Meta Ads Skills by PaidSync.ai, a Claude marketplace plugin, that audits a Meta (Facebook and Instagram) ad account end to end. Among its checks is whether each ad set can exit learning on its optimisation event, the event that the ad set is optimised for. The audit also covers attribution settings, campaign structure and how the budget is split.